A reference swatch that Claude compares against each new sample stays the same from one call to the next, yet a base64 source would ship its full data every time. Storing it once and pointing to it afterward skips both the encoding and the resending. That option is closed on the base64-only platforms, namely Claude Models on Google Cloud (Google managed) and Amazon Bedrock. Elsewhere, the tool for it is the Files API, with the `file_id` that an upload returns.